**Q: Our Working Group's MCP extension has been in Beta for a while and feels settled. What's the actual procedure to call it Stable?**

You need another proposal. Under SEP-3392, the Model Context Protocol's Extension Lifecycle process (created 2026-09-25), an extension enters Stable through a second Extensions Track SEP, the first being the one that took it into Beta. Either an Extension Maintainer (a maintainer listed in the repository's `MAINTAINERS.md`) or the Working Group submits it, and it goes through the same review and acceptance process as a Standards Track SEP.

Two things happen once that SEP reaches Final. The extension moves to `specification/stable/<name>`, and the Extension Maintainers publish the first Stable revision. The directory move itself is a pull request that links the SEP and that a Core Maintainer approves.